What can a person with network access but no credential obtain from a self-hosted Claude Managed Agents server? They can load the console webpage, though they can't act in it without signing in through your identity provider. If metrics are exposed and the person can reach that address, they can read those too, because the Prometheus metrics endpoint checks nothing. The opt-in listener that serves the optional proxy between sandboxes and the internet, the egress gateway, is different: it requires the gateway's key.